Diego freelances for several clients and wants the same allow and deny rules to follow him into every project. He found a JSON file with Claude's name in his home directory, `~/.claude.json`, and pasted the rules there. Claude behaves as though they do not exist.

Claude Code has two different files with similar names. `~/.claude.json` holds app state and UI toggles, and global permissions or hooks added to it are ignored. The keys `permissions`, `hooks`, and `env` belong in `~/.claude/settings.json`, inside the `.claude` folder.

Diego should take his `permissions` block out of `~/.claude.json` and put it in `~/.claude/settings.json`, along with any global `hooks` or `env` entries. Running `/permissions` in a session then shows the resolved allow and deny rules in effect, and `/hooks` shows the active hook configurations.